`allowManagedHooksOnly` and `disableAllHooks`, when set in the JSON on the Enterprise Admin Console's **Claude Code** page, affect Code sessions in Claude Desktop 19.56994.0 or later. There they also turn off the hooks of plugins that the organization delivers through Claude Desktop. To keep such a hook under `allowManagedHooksOnly`, the admin adds it to the JSON. A third setting, `disableSideloadFlags`, makes Code sessions start without those plugins when it is `true`, so the plugins' hooks stop too.